**Q: I want text to appear as it's written in my Claude Managed Agents UI. I assume those partial chunks are display-only and I should store the final message instead. True?**

True. Live text previews are best-effort and never persisted, and the buffered `agent.message` that follows them is the record.

Previews are opt-in. Add this parameter to the session's stream URL, `/v1/sessions/:id/events/stream?beta=true`:

```
event_deltas[]=agent.message
```

You then receive `event_start` and `event_delta` events while the model is still writing. They are stream-only events.